SDK calls in the `client.beta.deployments.*` and `client.beta.deployment_runs.*` namespaces work without any header code from the developer, even though cron-scheduled deployments in Claude Managed Agents are a beta feature gated by a header. The SDK sets that header itself for both groups of methods. Someone who writes the same request with curl has to supply it, under the name `anthropic-beta` and with the value `managed-agents-2026-04-01`.